**Bucket name, KMS key and IAM roles after first use**

The bucket name, the KMS key and the IAM roles of a customer-owned Amazon S3 bucket are the three items to treat as tied to your organization once a workspace has used the bucket. This applies to customer-owned storage in Enterprise Frontier Safeguards (EFS), a beta feature of Claude Platform. The condition is past use by a workspace, and it is worth remembering when you delete the bucket's External Storage, which is Anthropic's record of the bucket.